**A finished job that couldn't be deleted because of a submodule**

Elena works on firmware in a repository with a git submodule. She tried to delete a finished Claude Code job, was refused, and read that its working directory contained a nested repository, although she had changed nothing in the submodule.

Deleting a session in agent view (research preview) removes the git worktree Claude created for it. The delete is refused when git or a `WorktreeRemove` hook can't remove that worktree, and Claude Code can then offer to delete again and remove the directory anyway. Before Claude Code v2.1.274, any submodule checkout blocked that offer.

Version 2.1.274 stopped a checked-out submodule from blocking it when Claude Code verifies that the submodule has no uncommitted changes to tracked files. Uncommitted work inside one counts as uncommitted changes, and the message names the submodule. On v2.1.274 or later, Elena can delete again if nothing else blocks the offer.